A firmware developer sees that his device's daemon starts happily with two modes enabled that cannot both apply. It prints no warning, the manual is silent, and he cannot say which mode takes effect.

This matches inconsistent combinations, the second finding class of the Configuration Interaction Audit, which is stage 3 of the attack-surface-analysis skill in the Claude Security plugin for Claude Code. An inconsistent combination is an assignment the program accepts without error, warning or documented description, although the code requires it excluded.

The class names three possible consequences. One enabled feature is made unusable while its code stays reachable. Attack surface that the combination implies is off remains reachable. Or two mutually exclusive features leave an undefined winner, which is what the developer is facing.